Claude Tag read-only mode stops most manual edits to Claude Tag settings before they happen. It is useful alongside Anthropic's Terraform provider, whose `anthropic_beta_claude_tag_*` resources manage Claude's settings in Slack channels and workspaces. Terraform reverts manual edits: the next `terraform apply` undoes most changes made outside Terraform. Neither mechanism covers every edit. The Claude Tag API that these resources call is in beta and available to Claude Enterprise organizations only.